**Network spellings that older Claude Code versions let through**

Reaching a file inside the checkout by its UNC or `/net` spelling once raised no block in Claude Code. The reason was that the worktree-isolation guard, which keeps operations out of the shared checkout, looked at path text and nothing else. If the same kind of path is refused today in a session with a local checkout but passed on an older install, the version explains the difference. The text-only comparison applied to releases before v2.1.217.